Three AWS options, two Google Cloud options, Microsoft Foundry and the Claude API add up to seven places where the Messages API can stream a tool's input unbuffered. The AWS group consists of Amazon Bedrock, Amazon Bedrock (bedrock-runtime) and Claude Platform on AWS. The Google Cloud pair is Claude Models on Google Cloud (Anthropic managed) and Claude Models on Google Cloud (Google managed). On any of them the streamed input is unvalidated and may be invalid JSON. The feature they share is fine-grained tool streaming.